**Why an event's channel ID is absent from API responses**

Searching Claude Tag API responses for the ID on an Activity Feed event turns up nothing. Events name a Slack channel or workspace by an agent ID starting with `cagt_`, which this beta, Claude Enterprise-only API never returns. Slack's IDs, `slack_team_id` and `slack_channel_id` (empty for a workspace), sit next to `agent_id` on one event type, provided the feed recorded it: `ccr_agent_slack_binding_created`.